To watch a Claude Managed Agents session as it works, a TypeScript program subscribes to the session's events over SSE (server-sent events). Agent messages, tool calls and status changes all arrive on one stream, so the consumer tells them apart by switching on `event.type` inside a `for await` loop. The call that provides this stream in `@anthropic-ai/sdk` is `client.beta.sessions.events.stream`, under the `beta` namespace, and it takes the session ID.

```typescript
const stream = await client.beta.sessions.events.stream(session.id);
for await (const event of stream) {
  switch (event.type) {
    case "agent.custom_tool_use":
      console.log(event.name);
      break;
  }
}
```